How can a computer science student tell that her freshly installed Claude Code add-on really ran? The hello-world sample from the plugin-dev plugin's plugin-structure skill (anthropics/claude-plugins-official) handles this in its `commands/hello.md` file. The command tells Claude to output a fixed greeting and adds: "Include the current timestamp in the greeting to show the command executed successfully." After installing the plugin, she starts `claude` and types `/hello`. The example shows this session:

```
$ claude
> /hello
Hello! This is a simple command from the hello-world plugin.

Use this as a starting point for building more complex plugins.

Executed at: 2025-01-15 14:30:22 UTC
```

The greeting text comes from the command file, and the time on the last line is the evidence of execution.